A stacked area chart, a stacked bar chart, a 2-way heatmap and a set of horizontal bars cannot be omitted from the chart package for an initiation report made with Anthropic's initiating-coverage skill. In that order they show revenue by product (`chart_03`), revenue by geography (`chart_04`), discounted cash flow (DCF) sensitivity (`chart_28`) and the valuation football field of valuation ranges (`chart_32`). The skill, part of the financial-services GitHub repository, labels these the four mandatory charts of Task 4, Chart Generation.